`anthropic_beta_agents` is a data source in the Anthropic Terraform provider, which is installed from the Terraform Registry as `anthropics/anthropic` and is in public beta. It returns Claude Managed Agents agents in `items`, a read-only attributes list with one entry per agent. None of its arguments is required: `betas`, `created_at_gte`, `created_at_lte`, `include_archived` and `max_items` are all optional, so an empty block is a valid configuration.

```hcl
data "anthropic_beta_agents" "all" {}
```